**Troubleshooting: a Claude Code feature is turned off and you don't know why**

Several Claude Code features can be disabled by a setting. Each key in this entry is allowed in any settings file, so check all four places: `~/.claude/settings.json` (user), `.claude/settings.json` (project), `.claude/settings.local.json` (local) and the managed settings your organization deploys.

**The Artifact tool is unavailable.** Search for `enableArtifact`. One `false` in any file turns the tool off, and no file can switch it back on, so adding the key to your own settings will not help. The fix has to happen in the file that holds the `false`.

**Remote Control is off.** Look for `disableRemoteControl`, the key that turns that feature off.

**Dynamic workflows are off.** Two keys are involved. `disableWorkflows` turns them off for everyone. `enableWorkflows` is the one meant for your own use, and it turns workflows on or off against your plan's default. Check both keys, and keep the plan's default in mind.

**`/rewind` does not restore files.** The command restores file snapshots, and `fileCheckpointingEnabled` turns those snapshots off or on. See whether a file has disabled them.

**Fast mode has to be turned on in every session.** `fastModePerSessionOptIn` requires developers to enable fast mode each session. The related key `fastMode` turns fast mode on, but only for sessions where fast mode is available, so an unavailable session is another possible explanation.